**Clipboard unchanged after Claude pipes text to it**

You ask Claude to copy something, it pipes the text to a clipboard tool, and your clipboard still holds the old content. With sandboxing on in Claude Code, a sandboxed Bash command may be unable to reach the system clipboard, which affects tools like `pbcopy`, `xclip`, and `wl-copy`. Be careful with the apparent fix: for a piped call, adding `xclip *`, `pbcopy *`, or `wl-copy *` to `excludedCommands` is not enough by itself to take it outside the sandbox.